**`upstream_request_id` and the `request-id` header on the Claude apps gateway**

`upstream_request_id` is a field in the Claude apps gateway's `inference` audit event. It holds the request ID issued by Amazon Bedrock, the Anthropic API or another upstream provider, and it is intended for support cases. `request-id` is a header on the gateway's successful inference responses, and it makes `request_id` in Claude Code telemetry match the gateway's audit log. Claude Code 2.1.295 added both on October 8, 2026.